The stop button in the Code tab of the Claude desktop app interrupts Claude immediately, whatever it is doing in the current Claude Code session. It is one of two ways to redirect Claude, and both work at any point. The other is to type a correction in the prompt box and press **Enter**, which sends the message while the running action carries on. The Code tab, found at the top of the app's sidebar, is available with a Pro, Max, Ultra, Team, or Enterprise subscription.